Halfway through an afternoon of repeated checks, data engineer Wei notices that Claude Code's status reports are too wordy. Her instinct is to stop the run, rewrite the instructions and start again. She is also tempted to paste her team's entire runbook into the instructions.

There is no need to restart. Her repeating run is a bare `/loop` driven by `loop.md`, the Markdown file that supplies Claude Code's default loop prompt. Claude Code picks up edits to that file on the next iteration, so she can add a line such as "report in one sentence" and save while the loop keeps running.

Pasting the runbook is a poor idea, though. Content in `loop.md` beyond 25,000 bytes is truncated, so anything past that point never reaches Claude. She should keep the file concise and limited to the instructions that matter.